**How a Claude for Manufacturing page identifies itself**

Which plant a page covers, what the page is for, and when it was generated are the first things a reader sees on any artifact from the Claude for Manufacturing plugin. No hero and no illustration appear there. Where areas and shifts are named, the words are the plant's own, as recorded in the config profile that the `onboarding` skill captures. The plugin's artifact style guide fixes this identical opening as its header component, marked up with the `page-header` class:

```html
<header class="page-header">
  <div>
    <h1>Data Quality Report</h1>
    <p class="meta">Fairview Plant · Generated Sep 8, 2026 06:12</p>
  </div>
</header>
```